**`/feedback` and `/bug` after a refused report**

In Claude Code, `/feedback` and `/bug` can answer with the "disabled by your organization's policy" message after the feedback service has refused a report you sent. One such refusal reads `Couldn't send feedback: Feedback has not been enabled for your organization.` The effect lasts seven days from that refusal on the same machine, and it applies on every plan, Pro and Max included. Once the seven days are over, send a report again to find out whether the service still refuses it. Versions before v2.1.319 didn't show the message after a refusal.